**Q: We're starting with stock data on viaNexus vAST but will probably want macro data next quarter. My understanding is that we won't need to touch our client code or redeploy. Is that so?**

Yes, that matches how viaNexus describes it. The feature is called "Zero-Redeploy Dataset Upgrades." A client connects once to the viaNexus vAST server via standard MCP protocols. After that, subscriptions for stock market, corporate event and macro data can be expanded in the viaNexus console with zero client code changes. Adding macro data later is therefore a subscription change made in the console, while the existing MCP connection and client code stay as they are.